"Let Claude approve when Code Review passes" is one of two starter policies for Claude Approvals, the check that reports who still has to approve a GitHub pull request. Once it is enforced, a pull request that passes Claude's review usually needs only its author. Changes under `.claude/` are the exception, because the policy asks for two people there. Other pull requests usually need one person besides the author.